A developer at a podcast-production service is annotating a diagram of the API calls made by his show-notes agent. He wants each call labelled with how its data is handled, and he needs to know which URL paths share the same terms.

His agent runs on Claude Managed Agents (beta, header `managed-agents-2026-04-01`, on the Claude API and Claude Platform on AWS). Its data-handling status applies to three endpoints:

* `/v1/agents`
* `/v1/sessions`
* `/v1/environments`

One label covers all three. They are not eligible for zero data retention (ZDR), except for self-hosted Managed Agents under Legacy ZDR. They are also not eligible for HIPAA, a status that holds for every Managed Agents sub-feature, including the webhooks that notify his server of state changes. Beside `/v1/sessions` he can add that sessions, the long-running interactions with an agent, are stateful and that transcripts persist until he deletes them.